Slide decks and designs got different approval rules in Claude Desktop v19.56994.1 (2026-12-22) for third-party (3P) deployments. In Manual mode, a task asks before it makes a deck or design and again before it first saves it, but it no longer asks at each later save. Scheduled tasks became able to make and save slide decks and designs without asking.